Competence, supervision and verification are the three requirements for generative AI use that a clinic drafting tool attributes to ABA Formal Opinion 512 (2024). The tool pairs that citation with a statement about its own work: "This draft is designed to be supervised and verified — it is not designed to be trusted without that." Both appear in the closing lines of the output format for `/legal-clinic:draft`, a skill in the legal-clinic plugin of Anthropic's claude-for-legal repository.